**All our infrastructure runs through Claude Platform on AWS, and I'd love an agent that answers chat messages while a long tool call is still going. What can I pick from?**

The feature you're describing is async tools in Claude Managed Agents, which is in beta on Claude Platform on AWS. Your options there are:

* Claude Haiku 5.5
* Claude Sonnet 5, 5.5, or 5.6
* Claude Opus 4.8, 5, 5.5, or 5.6
* Claude Fable 5, 5.1, or 5.2

That comes to 11 models, and no Claude Mythos model is among them. Once you've chosen, send the beta header `managed-agents-2026-04-01` and set `async_tools` to `{"type": "enabled"}` when you create the session.